**Q: Our admin controls plugins and hasn't made the Human Resources one available in Claude Cowork. Am I blocked from running a new-role intake until they do?**

No. The Human Resources plugin is optional for the new-role intake in Claude Cowork. If your admin manages plugins and it isn't available yet, skip that step. The plugin supplies `/recruiting-pipeline`, a skill pre-structured for the intake, but the plain prompt works without it. Point Cowork at a folder holding your role spec template, leveling guide and team charter. Then ask it to walk you through the intake, push back where you're vague, write the role spec in your standard format, and list what's still open for the recruiter.